**Claude Tag: "I hit repeated API server errors"**

"I hit repeated API server errors. I'll retry automatically in about 2 minutes — no need to do anything. Mention me to retry sooner." is a message Claude Tag posts in a Slack thread. It means that the API serving the session returned repeated errors. The work isn't lost. The user can wait for the automatic retry, or mention `@Claude` in the same thread to retry sooner.